**How a Kubernetes pod authenticates to the Claude API with Workload Identity Federation**

Workload Identity Federation (WIF) lets a pod in a self-managed Kubernetes cluster reach the Claude API using a projected service account token, a JWT that the cluster signs and writes to a file inside the pod. That JWT is exchanged for an Anthropic access token, and the Anthropic SDK performs the exchange on the application's behalf.

Five environment variables in the pod spec tell the SDK what it needs:

- `ANTHROPIC_IDENTITY_TOKEN_FILE`, the path where the projected token is mounted
- `ANTHROPIC_FEDERATION_RULE_ID`
- `ANTHROPIC_ORGANIZATION_ID`
- `ANTHROPIC_SERVICE_ACCOUNT_ID`
- `ANTHROPIC_WORKSPACE_ID`, required when the rule covers multiple workspaces

Once these are present, the SDK opens the token file afresh for each exchange. This fits the way Kubernetes behaves, because the `serviceAccountToken` projection rotates the JWT on disk before `expirationSeconds` elapses. The SDK also renews the Anthropic access token by itself, so application code needs no refresh loop.

An exchange that succeeds returns two values worth recognizing: an `access_token` whose value begins with `sk-ant-oat01-`, and `expires_in`, which is expressed in seconds.

In Python, the client constructor takes no arguments, since everything comes from the pod's environment:

```python
import anthropic

client = anthropic.Anthropic()

message = client.messages.create(
    model="claude-opus-5-6",
    max_tokens=1024,
    messages=[{"role": "user", "content": "Hello, Claude"}],
)
print(next(block.text for block in message.content if block.type == "text"))
```

The final line picks the first content block whose type is `text` and prints it.